Jonas teaches a seminar on project stewardship and wants his students to see the reasoning behind an emergency leadership rule, not only the rule itself. He picks the Model Context Protocol (MCP) and its handling of a total leadership departure.

SEP-2085, created 2025-12-05 and Final, explains each piece. If all Lead Maintainers depart, the Core Maintainers hold fallback authority to select new leadership, which prevents a governance vacuum. They must appoint a successor by majority vote within 30 days, a limit meant to keep succession prompt while leaving adequate time for deliberation. In the interim the project operates by two-thirds vote of Core Maintainers, a supermajority intended to ensure that major decisions have broad support during the transition.

Jonas can present the SEP as a historical record of the accepted design, reminding students that changes made after finalization are not reflected in it.